A recruiting assistant connects to an MCP server that uses OAuth 2.0. Access tokens expire, so the developer wrote a scheduled job that renews them, and the job keeps breaking.

In Claude Managed Agents (beta), she can store the login in a vault, the collection of one user's credentials, as an `mcp_oauth` credential. This type is meant for MCP servers that use OAuth 2.0. When the credential includes a `refresh` block, Anthropic refreshes the access token on her behalf once it expires, which retires the scheduled job.

She must say how the refresh call authenticates by setting `refresh.token_endpoint_auth.type` to one of three values:

* `none` is for a public client.
* `client_secret_basic` uses HTTP Basic authentication with the client secret.
* `client_secret_post` places the client secret in the POST body.